**One release-notes skill, many channels**

Darnell wrote a skill that drafts release notes and committed it to the `.claude/skills/` folder of the web app repository. It works well when engineers ask Claude in Slack to work on that repository. Then the support and marketing channels try it, and Claude doesn't have the skill. Darnell considers copying the folder into every repository the company owns.

In Claude Tag, repository skills apply only in sessions that have that repository. They load after Claude clones it, and a session starts with no repositories checked out, so a thread that never brings in the web app repository never gets its skills.

Copying isn't needed. To give a skill to every channel under a scope, add it through a skills repository. Darnell moves the release-notes skill there and leaves skills specific to the web app in its own `.claude/skills/` folder.